Pointing only a fallback path at Claude Fable 5.2 brings in the same differences from Claude Opus 5.5 as moving primary traffic there. Either way, the Python edit for Messages API code is:

```python
model = "claude-opus-5-5"  # Before (or "claude-opus-5-6")
model = "claude-fable-5-2"  # After
```

For code leaving Claude Mythos 5.1, first confirm that the organization has access to the newer Mythos model, which Anthropic offers only to organizations verified through its verification programs. Then `model = "claude-mythos-5-1"` becomes `model = "claude-mythos-5-2"`.